**Why a streaming method is refused with `--cli`**

Holding a stream open requires a process that stays alive, and a run of the MCP Inspector CLI client ends as soon as it has printed the result of its single request. For that reason the CLI refuses any `--method` value that is stream-only or session-only. Two methods turned away on these grounds are `events/stream` and `logging/tail`.